A real-estate listing generator needs a dollar figure logged for every call to Claude Opus 5.5. The Python SDK's `response.usage` holds the counts, and list prices per million tokens are $4.00 input, $0.20 cache read and $20.00 output.

```python
client = anthropic.Anthropic()
response = client.messages.create(
    model="claude-opus-5-5",
    max_tokens=1024,
    messages=[{"role": "user", "content": "Describe a two-bedroom flat"}],
)
usage = response.usage
cache_writes = usage.cache_creation
writes_1h = cache_writes.ephemeral_1h_input_tokens if cache_writes else 0
writes_5m = cache_writes.ephemeral_5m_input_tokens if cache_writes else 0
cost = (
    usage.input_tokens * 4.00
    + writes_1h * 4.00 * 2.0
    + writes_5m * 4.00 * 1.25
    + (usage.cache_read_input_tokens or 0) * 0.20
    + usage.output_tokens * 20.00
) / 1_000_000
print(f"Request cost: ${cost:.6f}")
```

Prompt cache writes bill at 2x the input price for 1-hour entries and 1.25x for 5-minute entries, and both count as 0 when `usage.cache_creation` is absent. Another model needs its own three prices, because the 0.05x cache-read multiplier on Opus 5.5 differs by model.